**Q: I'm building my first Claude Code plugin and want it to ship an MCP server. Do I have to type the whole server config into `plugin.json`, or can it live somewhere else?**

It can live elsewhere. The `mcpServers` key in the plugin's manifest, `.claude-plugin/plugin.json`, accepts any of these:

- A `.json` file path such as `"./mcp/servers.json"`, which Claude Code reads as an `mcpServers` map.
- A path to an MCP bundle, such as `"./bundle.mcpb"`.
- A URL to an MCP bundle, such as `"https://example.com/server.mcpb"`.
- An inline map of server configs keyed by server name.
- An array that mixes these shapes.

An MCP bundle is a `.mcpb` or `.dxt` file that Claude Code extracts to read the server config. Bundle paths and URLs with any other extension fail validation. Local paths are relative to the plugin root and start with `./`.